For documentation, articles and similar pages that consist mostly of text, the browser toolset in the Claude Messages API offers a way to pull out the visible wording as plain text, with priority given to article content. An optional tab identifier selects the tab, and the active tab is the default. This tool is named `get_page_text`.

```
BrowserGetPageTextInput
  tab_id: optional string or null
```